To make code from GitHub available at a path such as `/workspace/repo` in a Claude Managed Agents (beta) session, describe the repository when the session is created. The description gives the repository URL, the mount path and a GitHub token. The PHP SDK accepts it as an entry of `resources` whose type is `github_repository`. In this example, `$vault` is a vault holding the GitHub MCP credential.

```php
$repo = [
    'type' => 'github_repository',
    'url' => 'https://github.com/org/repo',
    'mount_path' => '/workspace/repo',
    'authorization_token' => 'ghp_your_github_token',
];

$session = $client->beta->sessions->create(
    agent: $agent->id,
    environmentID: $environment->id,
    asyncTools: ['type' => 'enabled'],
    vaultIDs: [$vault->id],
    resources: [$repo],
);
```